`{lang}/claude-api/sdk-upgrade.md`, where `{lang}` stands for the SDK language, is a file bundled with the claude-api skill. It is the executable form of an Anthropic SDK major-version upgrade guide. The file is not the final authority: if it disagrees with the upgrade guide in the SDK's GitHub repository, the repository guide wins. For the Python SDK's move from 0.x to 1.x, the repository guide is `MIGRATION.md` in `anthropics/anthropic-sdk-python`.